An independent trader asks for a preview of a company's coming quarter and then wonders where the finished report will turn up. Phase 8 (Output) of the earnings-preview-single skill in the S&P Global plugin gives Claude three closing steps. First, Claude writes the complete HTML report to the current working directory, under a name that carries the ticker and the date:

```
earnings-preview-[TICKER]-YYYY-MM-DD.html
```

Second, it opens that file in the browser:

```
open earnings-preview-[TICKER]-YYYY-MM-DD.html
```

Third, it tells the user the file has been created and summarizes the key findings. The trader therefore gets the main conclusions in the conversation and the full document, a self-contained HTML file, in the folder where the work was run.